Amazon Bedrock is currently the only place where Claude can be fine-tuned, that is, retrained on a dataset you supply so that it adapts to your use case. A team that wants this for legal summarization has to do the work there. AWS published a launch blog post about fine-tuning Claude 3 Haiku in Amazon Bedrock, and it carries additional details: https://aws.amazon.com/blogs/machine-learning/fine-tune-anthropics-claude-3-haiku-in-amazon-bedrock-to-boost-model-accuracy-and-quality/.